**Selecting usage that's missing a tag**

*How do I say "no `owner` tag" in a Usage and Cost Analytics API filter? And what happens if nobody has created `owner` yet?*

Send an empty entry for the key:

```
tags[claude_project][owner][]=
```

That selects usage with no value for the `owner` project tag. From the SDK or the `ant` CLI, pass an empty string as the value.

If your organization hasn't created the key, the empty entry matches all usage, while a filter with an actual value on that key matches nothing. So an unexpectedly complete or unexpectedly empty report is a reason to check that the key exists. The key is part of the URL and can appear in request logs. Project tag filters are in beta under the header `analytics-usage-cost-2026-08-24`.